`seedance-2.0-i2v` (Seedance 2.0 Image-to-Video) is allowed by the QuickDesign skill in just two situations. The first is when the user has named it explicitly, for example by saying "use i2v". The second is when `seedance-2.0-r2v`, the reference-to-video model that the skill uses by default, is unavailable or inactive in the model registry. Claude checks the registry with this QuickDesign CLI command:

```bash
quickdesign video models
```